"Is it stuck, or just slow?" Hana, a data engineer, asked herself this whenever Claude Code in VS Code went quiet. She had taken to glancing at the clock to judge how long a turn had been running, and she suspected that her team's Stop hook caused some of the pauses.

Her answer is in the working line, the status line shown while Claude is busy. In Claude Code 2.1.334 (December 1, 2026), the working line in the new look of the VS Code extension was improved to show the elapsed time. It also began saying when Claude was thinking, when Claude Code was starting, when a slow Stop hook was running, and when the server was overloaded or silent.

With the new look on that version, Hana can read the line to tell her own slow hook apart from an overloaded server or ordinary thinking time.